**How to configure Claude Desktop sign-in when the organization uses Microsoft Entra ID**

These steps use Claude Desktop managed configuration keys. Each step names the release that added its key.

1. **Choose the sign-in flow for inference.** Version v1.25927.0 (2026-08-04) added two enum keys: `inferenceGatewayOidcAuthFlow` for the gateway sign-in flow and `inferenceVertexWorkforceAuthFlow` for the Workforce Identity sign-in flow. In JSON configuration, used for a local file or a bootstrap server (a server that delivers configuration remotely), the setting is `inference.credential.authFlow`, and its value is `browser` or `broker`:

```json
{
  "inference": {
    "credential": {
      "authFlow": "broker"
    }
  }
}
```

2. **Leave the resource indicator unset.** The subfield `inferenceGatewayOidc.resource` (JSON `inference.credential.oidc.resource`) arrived in v1.30096.1 (2026-08-13). It is an RFC 8707 resource indicator, sent on gateway sign-in and on token refresh so that the identity provider (IdP) restricts the access token's audience to the gateway. With Microsoft Entra ID, do not set it.

3. **Unblock managed connectors under Conditional Access.** A managed connector is an entry in `managedMcpServers`. Release v1.25927.0 gave it the subfield `managedMcpServers[].oauth.authFlow`, which lets the connector sign in through the operating system's Microsoft Entra account broker on Windows and macOS. Conditional Access policies that require a managed device then no longer block it. A device without a broker keeps using browser sign-in.

4. **Set up GitHub with its own OAuth app.** The built-in `github` server, also added to `managedMcpServers` in v1.25927.0, needs `server` set to `github` and your own GitHub OAuth app client ID, with the device flow enabled. Use `host` to point it at a GitHub Enterprise Server instance, `toolsets` to choose which toolsets load, and `readOnly` to offer read tools only.